How does data get into Claude's code execution tool, and how do the results come back out? A developer uploads the input, such as a dataset or a document, and refers to it in the request. When the tool creates an output, such as a chart, the developer downloads that file. Both the upload and the download go through the Files API, which fits this use especially well.